**Three workspace checks ahead of a managed agent's model switch**

Can the workspace use the new model? Are its rate limits for that model high enough? Does it satisfy any data retention requirement attached to the model? Answer these before updating an agent in Claude Managed Agents (beta). The last question is easy to miss because the failure arrives late: with the required retention absent, the API can accept the update, and the problem surfaces only once a session calls the model. It shows up as a `session.error` event.